The current Claude lineup has four models. Prices below are base prices per million tokens, and the cutoff is the reliable knowledge cutoff, the date through which a model's knowledge is most extensive and reliable.

| Model | Input / output price | Knowledge cutoff |
| :---- | :---- | :---- |
| Claude Fable 5.2 | $8 / $40 | Jun 2026 |
| Claude Opus 5.6 | $4 / $20 | Oct 2026 |
| Claude Sonnet 5.6 | $2 / $10 | Oct 2026 |
| Claude Haiku 5.5 | From $0.10 / $0.50 | Jun 2026 |